Check first whether a Claude Console organization that you belong to already has access to self-hosted Claude Managed Agents. If one does, sign in to the Claude Console (https://platform.claude.com) and switch over to it. If none does, access has to be requested, and the people to ask are your Anthropic account team.